A research-notes app rebuilds each conversation from its database before calling the Claude API. As a shortcut, it stores attached papers under the assistant's turn and pastes earlier cited answers into the user's turn. On API version `2026-10-21`, these rebuilt conversations are rejected with HTTP 400.

Both shortcuts hit validation rules on that version. A `document` block placed directly in an `assistant` message returns a 400 validation error. So does a `text` block with non-empty `citations` in a `user` message.

The rebuilding code needs two checks before it sends. No message with the `assistant` role may directly contain a `document` block, and no `text` block in a `user` message may carry citation entries. Retrying the unchanged request will not work, since a 400 `invalid_request_error` from the Claude API is not retryable.